**What a `tool.check` mod can override in an unmanaged setup**

A mod that handles Claude Code's `tool.check` event has wide power when the setup has no managed settings, no `managed-mcp.json` file, and no Team or Enterprise `/login` as the session's credential. There it can approve a call that a `PreToolUse` hook blocked, and some calls that a deny rule refuses. A call it approves can skip the prompt from an ask rule, a `PreToolUse` hook, or `permissions.blockReadsOutsideWorkingDirectories`. The approved call can also skip your `--permission-prompt-tool` or your Agent SDK `canUseTool` callback.